Suppose a company's engineers use Claude in a vendor's coding assistant while an internal tool calls Anthropic with no vendor involved. One approval serves both kinds of traffic, even though the company applied from the vendor's link in the Verification Portal, Anthropic's site for applying to programs. That approval is for Enterprise Frontier Safeguards (EFS, in beta). What remains for the internal tool is setup, and the steps for it are under Finish setup on the main EFS apply page.